Yesterday a film production office changed the budget code on one of its Claude projects, and another project shows up with its ID but no code at all. The developer maintaining the cost tracker is asked to fix both.

The codes are project tags, read through the Usage and Cost Analytics API's beta reports by project and project tag (header `analytics-usage-cost-2026-08-24`). A row with a project ID and no tag value holds usage in a project that had no value for that tag when the usage occurred. An upgraded project whose tags weren't copied is one example of how this happens.

For the recently edited project, a report may still show the previous value or no value. The developer should check the report again later. If it persists, the project tags guide lists the other causes.